**Q: Once the LSEG option vol workflow has built a surface, which numbers does it actually pull out of it?**

Three measures are taken from the surface. In the LSEG Financial Analytics Plugin, the `/analyze-option-vol` command generates the volatility surface in its second step, using `equity_vol_surface` for equities, indices and futures or `fx_vol_surface` for FX. It then extracts ATM (at-the-money) vol at each tenor, the 25-delta risk reversal and the 25-delta butterfly. The extraction list is the same whichever of the two tools was called, so a run on "EURUSD" and a run on ".SPX@RIC" pull the same three items. The final report of the command includes a vol surface summary table.